iTerm2's `tmux -CC` integration mode makes Claude Code start in the classic renderer, and so does connecting over SSH to Claude Code running on Windows. In the order Claude Code uses to pick a starting renderer, this rule comes before a saved `tui` setting, so a saved fullscreen preference doesn't apply there. It comes after `CLAUDE_CODE_NO_FLICKER=1`, which still starts fullscreen rendering (a research preview) in these setups. Attached background sessions render fullscreen regardless.